**The path of a streamed answer, from Claude to the customer's screen**

When a support chatbot streams, a reply from Claude reaches the customer in chunks of text instead of as one finished block. The purpose is to shorten the perceived wait: with a potentially long answer, a customer who watches it build up tends to have a better experience than one who waits for generation to finish, and engagement and satisfaction can improve.

The text crosses two connections. On the first, the application obtains the response from Claude through the Anthropic Streaming API. On the second, the application's own HTTP service passes text on to the client. Server-Sent Events (SSE) can serve here, since SSE lets a server stream responses to a client in real time. The result is the smooth, interactive feel that suits work with large language models.

The front end has two jobs. It must be set up to handle incoming chunks, and it should display each one the moment it arrives, so the answer appears to be typed live.

A last step is easy to miss because it does not show during an uninterrupted chat. The application needs a mechanism that saves the full response. Consider a customer who asks a car insurance assistant a detailed coverage question, navigates to another page partway through the reply, and later returns. The saved response lets that customer read the whole answer. If the customer then asks a follow-up question, a related property of the service matters: context retention, meaning that the service maintains the conversation's context across the departure and return so the exchange stays continuous.